The completion badge from the Claude Academy course "AI Fluency for students" can be both viewed and shared by the learner who earned it. It sits in the learner's account, where the learner can look at it and share a verifiable link to it. The badge becomes available there after the learner passes the course's final quiz with 80% or higher.